`AWS_SHARED_CREDENTIALS_FILE` and `AWS_PROFILE` are the environment variables through which a session finds its AWS credentials when Claude Desktop on 3P with Amazon Bedrock uses in-app AWS sign-in. As each task or Code session begins, the app trades its stored IAM Identity Center token for short-lived AWS credentials, limited to the configured account and permission set. It writes those credentials to the session's AWS credentials files. Because the session reads the files by way of these two variables, the secret values themselves never travel as environment variables.